**Explanations for stopped MCP servers and ignored plugin fields**

If MCP servers stop loading midway through a Claude Code session because an administrator added a file, the user now gets a message giving the reason; the file is `managed-mcp.json`. Likewise, when a plugin's `author` or `homepage` field, or another such field, is malformed in `plugin.json` and gets ignored, both `claude plugin list` and `/plugin` carry a note about it. These two notices date from Claude Code 2.1.326.